**One thread in my workflow run is going nowhere useful. I have its ID, so can I stop or archive only that thread?**

Neither works in Claude Managed Agents (dynamic workflows, beta). A client can't stop a run's thread by ID, and archiving one while its run is open returns 400 with `error.details.error_code: "workflow_run_open"`, unless the server already archived it.

No event you send ends the whole run either, including `user.interrupt`. Send a `user.message` asking the agent to stop its runs, and a stopped run ends with this `result`:

```json
{"type": "stopped"}
```

Archiving the session can also end runs: an archive that succeeds stops each open run. That request might return 400 while a run is open.